**Where the AWS region goes when listing session events**

An AWS region appears directly in the hostname when a client fetches the events of a Claude Managed Agents session (beta) through AWS. It sits between `aws-external-anthropic.` and `.api.aws`, and the usual `/v1/sessions/$SESSION_ID/events` path follows. The resulting address, `https://aws-external-anthropic.$AWS_REGION.api.aws/v1/sessions/$SESSION_ID/events`, is the List Events endpoint for Claude Platform on AWS, used there in place of the Claude API's `api.anthropic.com` host.